**Q: Is there anything built into the Claude API that lets a very long conversation keep going past the context window limit, or must I write my own summarizer?**

There is a built-in option called server-side compaction. It automatically summarizes earlier parts of the conversation on the server, which allows the conversation to continue beyond the context window limit. The context window is all the text the model can reference while generating a response, including the response itself.

Compaction is the feature to use when your conversations regularly approach that limit, and it is the primary context management strategy for long-running conversations and agentic workflows. Check your model first: compaction is in beta, and it is available for Claude 4.6 and later models and for Claude Mythos Preview.